A portfolio return of +3.8% QTD and +9.2% YTD, net of fees as the platform reports it, is set against +4.1% and +9.6% for a 60/35/5 blended benchmark in the fictional Miller example. Equities show 65% actual against a 60% target, a drift of +5%. Cash is $110K with no large flows in the quarter, and current positioning is described as US-heavy in equities. These illustrative figures fill the Portfolio Review of the sample `/pre-meeting` document in Anthropic's Claude for Financial Advisors plugin.